**I'm writing type annotations around the Claude Skills API. Is there a separate response class for create, get and so on?**

Not in the current API. Without the `skills-2025-10-02` header, responses use four types: `Skill`, `SkillVersion`, `DeletedSkill` and `DeletedSkillVersion`. The first two describe a Skill and one of its versions, and the other two cover deletions. The one-type-per-operation pattern you describe comes from the `skills-2025-10-02` beta, which has names such as `CreateSkillResponse` and `GetSkillResponse`. Those names describe the beta shapes, which requests sending the header still receive. If you are removing the header, update your annotations to the four current types.